**Questions and answers: legal and sales software in the Powered by Claude directory**

*What is the directory?*
Powered by Claude is a page on claude.com listing businesses that use Claude. Among them are products for lawyers and for sales teams.

*Which legal platform is aimed at in-house teams?*
GC AI is tailored for in-house legal teams and is built on Claude. The company says it uses Claude for contract analysis, redlining and legal research workflows, adding domain-specific prompting, system-level context and enterprise-grade guardrails.

*How does Harvey differ?*
Harvey is domain-specific AI for legal and professional services. It streamlines workflows in contract analysis, due diligence, compliance and litigation, and its listing names global law firms and Fortune 500 enterprises as users. Contract analysis is the task that both Harvey and GC AI name.

*Which product handles the work after a sales call?*
Attention, an AI sales agent platform, automates post-call activities. It also scores conversations and opportunities, and its agents handle updates to the CRM (customer relationship management system).

*Is any listed product itself a CRM?*
Day.ai is an AI-native CRM. It combines a meeting assistant, a CRM and a knowledge base in a single solution.

*What does Clay do?*
Clay calls itself a GTM (go-to-market) development environment. It provides AI-powered data enrichment and automated workflows, which its listing says help companies turn growth ideas into reality.